`label` is an optional field on a `Metric`, the object that defines a grading criterion in the hillclimb/v2 `state.json` schema. When you omit it, the metric's `id` is used in its place. Keep it to 14 characters or fewer: the legend in the generated eval report has limited width, and longer labels get truncated with an ellipsis.

```json
{ "id": "factual_accuracy", "label": "Accuracy", "kind": "float" }
```